**`/anthropic/v1/sessions/{session_id}` in Claude Managed Agents for Amazon Bedrock**

This path addresses one session in the beta Claude Managed Agents API for Amazon Bedrock, with `{session_id}` standing for that session's ID. GET on it is Get Session, POST is Update Session, and DELETE is Delete Session. Archive Session uses a longer path, with `/archive` appended, and takes POST.

```
GET    /anthropic/v1/sessions/{session_id}
POST   /anthropic/v1/sessions/{session_id}
DELETE /anthropic/v1/sessions/{session_id}
POST   /anthropic/v1/sessions/{session_id}/archive
```